An interactive bot in Zoom chat can answer custom slash commands through webhooks, show buttons that call back to the app, gather input with forms, and let people pick a channel, a member or a date and time from a dropdown. It can also post cards with headers, images and fields, and integrate a large language model like Claude or GPT. The `build-zoom-team-chat-app` skill in the partner-built Zoom plugin attributes this feature set to the Zoom Chatbot API.